**Q: I just added the USAFacts Government Data Connector to Claude and honestly I'm drawing a blank. What kinds of things should I try asking first?**

The connector's Claude marketplace listing suggests five starter prompts:

- "What's the national debt, and how fast is it growing?"
- "How does unemployment in my state compare to the national rate?"
- "What's actually driving inflation right now... rent, groceries, or something else?"
- "Where does federal spending go, and which agencies spend the most?"
- "How is the population in my state changing?"

Three of them look at the whole country, covering debt, inflation and spending, while two concern your own state. Put "use usafacts" at the start of whichever prompt you pick, since that phrase is how you use the connector.